`v2.5.0 (75746)` is the string found in the internal version file of `zoom-video-sdk-macos-2.5.0.zip`, a package of the Zoom Video SDK for macOS. Both the archive name and that version string are recorded as package evidence in the macOS versioning and compatibility reference, which ships with the partner-built Zoom plugin for Claude in Anthropic's knowledge-work-plugins GitHub repository.